A/B randomisation is one of two remedies for position bias in a pairwise eval on Claude Platform, where an LLM judge (a model acting as grader) compares two responses. Position bias means that the slot a response occupies affects the verdict. Randomisation picks the A/B order separately for every case. The other remedy is to score both orders and average the two results.